**`pres.SchemeColor`**

`pres.SchemeColor` supplies theme-linked colors in `pptxgenjs`, and Anthropic's pptx skill uses it for colors throughout a structured deck (theme, layouts, placeholders, sections).

```js
const C = pres.SchemeColor
```

`C.text1` and `C.text2` are `dk1` and `dk2`; `C.background1` and `C.background2` are `lt1` and `lt2`. Some options accept hex only, read from the deck's `THEME` object: `valGridLine.color`, `catGridLine.color`, `shadow.color` and, on a one-series bar chart, `invertedColors` or more than one `chartColors`. A scheme color placed there is written as `<a:srgbClr val="bg2"/>` without complaint. The hex values will not follow a later change of theme.